**This might sound silly, but I'm really going to miss the Claude model that's being retired. It had a personality I liked. Does Anthropic see that as a real loss, or just an upgrade?**

Anthropic recognizes that losing access to a model comes with costs for many users. It singles out people in your position: those who have come to value the unique character or capabilities of a specific Claude model on a personal level. Although deprecation and retirement are routine parts of the model lifecycle, Anthropic aims to provide resources, tools and guidance that minimize these costs and make transitions between models as smooth as possible. Its recommendations include trying newer models early, enabling memory, allowing Claude to search past chats, and using projects with custom instructions.